`purview_sensitivity_labels` is an optional field on the Claude Compliance API's `claude_file_uploaded` activity. It reports the Microsoft Purview sensitivity labels that the file had when it was uploaded, as one of four variants: Found, NotApplicable, Unreadable or NotChecked. The field is null or absent when no answer was recorded, for example because Anthropic had not enabled it for the organization when the file was uploaded. An absent value does not show that the field was off.